# Runbook: a two-stage simulation job

This job uses the Claude API's code execution tool with `claude-opus-5-6` and the Python SDK. Stage one simulates warehouse demand, and stage two plots the outcome and saves the chart locally.

**Stage one prompt.** Word the instruction as a command to execute, such as "Run the simulation and compute the weekly totals." Explicit requests to "run," "compute," or "execute" lead Claude to run code. For any borderline follow-up, add a phrase like "run code to verify this."

**Handoff.** Store the `id` from the `container` object at the top level of the stage one response, and pass that container ID back with the stage two request. Without it, stage two begins in a fresh container and can't see stage one's files.

**Variables.** If stage two relies on Python variables from stage one, container reuse alone isn't enough. Interpreter state persists with `code_execution_20260120` or later together with programmatic tool calling, in which sandbox code calls the request's other tools. Claude Haiku 4.5 offers neither programmatic tool calling nor this persistence, so on that model have stage one write its results to a file.

**Collecting the chart.** Files Claude saved to its output directory appear as IDs in the tool result and are fetched through the Files API. With `client` as the SDK client and `response` as the stage two reply:

```python
file_ids = [
    block.file_id
    for item in response.content
    if item.type == "bash_code_execution_tool_result"
    and item.content.type == "bash_code_execution_result"
    for block in item.content.content
]

for file_id in file_ids:
    client.files.download(file_id).write_to_file(
        client.files.retrieve_metadata(file_id).filename
    )
```

**Empty list.** The chart may have been written outside `$OUTPUT_DIR`, the directory whose top-level files are captured. It is still in the container, so reuse the container ID and ask Claude to copy the file there.